Which court does a DMCA counter-notice name, and who may serve papers? For a subscriber in the US, the consent goes to the federal district court covering the subscriber's own address; for one abroad, it extends to any district where the service provider may be found. Service of process must be accepted from whoever provided the takedown notification or that person's agent. This is the wording used in the §512(g)(3) element list of the ip-legal takedown skill, which Anthropic publishes in its claude-for-legal repository.